**Q: My Test users list vanished from the Claude Console. Did I break my Linked billing app?**

If the app's status on the OAuth apps page reads **Active**, nothing is broken: Anthropic approved the app and it's live. On approval, the Console hides the **Test users** list, and the **Who can link** setting changes to **Any Claude user**. The connections that your test users made stay in place.

The other possible outcome of a review is **Not approved**. In that case you can't publish the app again yourself, so don't plan on simply fixing something and resubmitting from the Console. Linked billing is part of the Claude Platform OAuth beta, and its behavior can change during the beta.